Nothing, or an assistant turn: those are the only things allowed to come next after an operator instruction inside the Claude API's `messages` array. When the instruction is first sent it can close the array, and on later requests the model's reply can sit right behind it, which satisfies the rule as the conversation grows. The entry under this constraint is the mid-conversation system message, written `{"role": "system", "content": "..."}`. It is available on supporting platforms and models such as Claude Fable 5.1 and Claude Sonnet 5.5, though not on Claude Sonnet 5.